Shoppers paste a product link into a price-comparison assistant, and the developer wants Claude to open that page and also search for rival offers. The code checks `server_tools.supported` in the Claude Models API and treats `true` as approval for both jobs.

That field covers only two tools, web search and code execution, and it is `true` when a model accepts at least one of them. A model could report `true` for code execution alone. Other server tools, such as web fetch for opening the link, aren't covered at all.

For searching, the assistant should read `server_tools.web_search.supported`. A `true` there means that the model accepts at least one version of the web search tool, which may not be the version the request names. Organization settings also apply: if an administrator has disabled web search, the request can fail on a model that supports it.